A research lab's software engineer wrote a function that posts messages to the lab's chat and added it to the server that forwards chat to Claude. Claude never uses it, and she wants a checklist of what is missing.

Her server is a Claude Code channel, an MCP server that pushes events into a session; channels are in research preview and require explicit enabling for Team and Enterprise organizations. Letting Claude answer takes a reply tool, which has three components:

1. A `tools: {}` entry in the `Server` constructor capabilities, so Claude Code discovers the tool.
2. Tool handlers that define the tool's schema and implement the send logic.
3. An `instructions` string in the `Server` constructor that tells Claude when and how to call the tool.

Her posting function is the send logic, so it belongs inside the handlers. She still has to add the schema, the capability, and the instructions.